A Messages API response may come back without a container, and the Anthropic Go SDK represents that case with an empty string as the id. A follow-up request, here called `next` and already built with `OfContainers` for its Agent Skills, should receive the id behind a guard. The field to test is `response.Container.ID`.

```go
// response came from client.Messages.New
if response.Container.ID != "" {
    next.Container.OfContainers.ID = anthropic.String(response.Container.ID)
}
```